The Messages API leaves two jobs with the developer on Claude Platform: writing the tool loop and managing the conversation history. Claude Managed Agents moves both jobs elsewhere. Anthropic runs the tool loop and also handles multiagent orchestration, while sessions keep history and files. The two products therefore differ in who drives tool use and in where state is held.